**Can I control prompt caching in Claude Code on Bedrock? Sometimes I want it off, and other times five minutes feels too short.**

Two optional environment variables cover those cases for Claude Code on Amazon Bedrock. One turns prompt caching off, and the other requests a longer TTL, meaning the lifetime of the cache:

```bash
# Disable prompt caching
export DISABLE_PROMPT_CACHING=1

# Request a 1-hour TTL instead of the 5-minute default
export ENABLE_PROMPT_CACHING_1H=1
```

Set the one that fits the situation. The longer lifetime costs more, because the 1-hour cache TTL is billed at a higher rate than the 5-minute default. Prompt caching may also be unavailable in some Bedrock regions.